"A runway to bigger ideas and angles I hadn't even considered" is how a data manager at a Texas food bank characterized what one model offered her beyond a direct answer. In her experience, no earlier model had felt as though it went past simply answering the question or task. The model was Claude Fable, and the remark, recorded in Anthropic's customer case study, came from Montgomery County Food Bank's Data Analytics Manager, Stephanie Arend.